An Azure subscription gets a later retirement date, February 22, 2027, if it sent requests to Claude Opus 4.5 before January 22, 2027. Without such earlier requests, the model retires for that subscription on January 22, 2027. This rule belongs to Microsoft Foundry, an Anthropic-operated platform, and it concerns the model with API ID `claude-opus-4-5-20251101`. Requests fail after the applicable retirement.